**Where hand-written code lives in Anthropic's Python SDK**

Helpers written by people, as opposed to the code generator, have a dedicated directory in `anthropics/anthropic-sdk-python`. Its helper packages are `streaming/`, `tools/`, `credentials/`, `environments/`, `middleware/`, `sessions/` and `_parse/`. Alongside them sit the shared modules `_files.py`, `_retry.py`, `_scoped_client.py` and `_stainless_helpers.py`. According to the repository's CLAUDE.md, the directory containing all of these is `src/anthropic/lib/`.